**A coworker told me to change my quick entry shortcuts under "Settings > Desktop app," but my Claude Desktop doesn't have that page. Where else would it be?**

You most likely have the older Settings layout. Quick entry, the Claude Desktop feature on Mac that opens Claude from any app, has its shortcuts managed in one of two places. In the current layout it's **Settings > Desktop app**, as your coworker said. In the older layout, go to **Settings > System**, listed under **This computer**. Either location holds the **Quick access shortcut** and **Voice shortcut** settings, where you can customize the keys or turn off one shortcut or both. Quick entry is currently macOS only, so Claude Desktop on Windows doesn't include these features.